**The six-step permission evaluation in the Claude Agent SDK**

Permission evaluation is the sequence of checks Claude Code applies when Claude requests a tool in the Claude Agent SDK. The order is fixed:

1. Hooks
2. Deny rules
3. Ask rules
4. Permission mode
5. Allow rules
6. The `canUseTool` callback

At any step, Claude Code can decide the call, route it to the application's `canUseTool` callback, or pass it along to the next step.